Ingrid has just swapped in a new encryption key for a customer's EU traffic and wants to retire her notes on the old one. First she needs to know which of the two keys the region is using at this moment.

The Claude API's Google-managed data controls for Claude on Google Cloud's Agent Platform separate the configured key from the applied one. Under `cmek`, the customer-managed encryption key control, `external_key_ids` lists what is configured. Each region's status has `effective_external_key_id`, the External Key (`ekey_...`) that the region applies now. While a replacement key is `pending` or `failed`, this field holds the previous key. It is `null` when the region applies no key.

Ingrid compares the two IDs after calling `GET /v1/user_profiles/{user_profile_id}/providers/google/data_controls`. The endpoint is in beta and needs `anthropic-beta: google-managed-data-controls-2026-09-01`.